**Pointing a Python patent-analysis pipeline at the newer Fable model**

Priya runs a nightly Python job that reads patent filings and writes prior-art memos with Claude Fable 5.1. She wants the job to use Claude Fable 5.2, whose input and output tokens cost less, and she wonders how much of the request has to change for the newer model to answer.

On the Claude API, the model ID selects the model, so she replaces one string:

```python
model = "claude-fable-5-1"  # Before
model = "claude-fable-5-2"  # After
```

The ID `claude-fable-5-2` also applies on Claude Platform on AWS, Google Cloud and Microsoft Foundry. Amazon Bedrock differs: it serves the model only on the `bedrock-runtime` endpoint, with an inference profile ID such as `global.anthropic.claude-fable-5-2`. The new string starts the migration without finishing it. Priya still has to review history edits, model switches, computer use, the advisor model and her evals.